**Annotated helper: one Python function for short and complex prompts on Claude Haiku 4.5**

A tutoring tool sends single-question requests to the Claude Messages API with extended thinking, the deprecated mode where the request carries a thinking budget. The helper checks the budget before calling the API through the Python SDK.

```python
import anthropic

client = anthropic.Anthropic()

def ask(prompt, budget=10000, max_tokens=16000):
    if budget < 1024 or budget >= max_tokens:
        raise ValueError("budget must be >= 1024 and < max_tokens")
    response = client.messages.create(
        model="claude-haiku-4-5",
        max_tokens=max_tokens,
        thinking={"type": "enabled", "budget_tokens": budget},
        messages=[{"role": "user", "content": prompt}],
    )
    for block in response.content:
        match block.type:
            case "thinking":
                print(f"Thinking: {block.thinking}\n")
            case "text":
                print(f"Answer: {block.text}")
```

**The guard.** It mirrors the API's rule: at least 1,024 tokens, and less than `max_tokens` so the answer fits.

**The defaults.** A budget of 10,000 under `max_tokens` of 16,000 is a valid pair. The `match` prints `block.thinking` for reasoning and `block.text` for the reply.

**Choosing an argument.** For a quick unit conversion, begin around `budget=1024`. For a multi-step proof, begin at 16,000 or higher, which means raising `max_tokens` too: `ask(proof, budget=16000)` fails the guard until `max_tokens` exceeds 16,000. Afterward, read `usage.output_tokens_details.thinking_tokens` on the response to learn how much was actually used, and adjust.

**The upper range.** More budget permits more reasoning, but each increase tends to return less and adds latency. Past 32,000 tokens, stop using this direct call and send the work through batch processing to avoid timeouts.

**The model line.** Swapping in a Claude 4.7 or later model makes this request fail with a 400 error, because those models don't support `"enabled"` with `budget_tokens`.